A small design agency on a Claude Team plan has just set up Claude in Slack. The founder asks Claude a question in a channel and gets no response. The agency has never bought credits, and that explains the silence.

Claude Tag bills channel work to the organization's usage balance. A Team plan has no usage balance until it's funded, and Claude won't respond in channels until it is. On a Team plan this step is required before anything runs, and it has two parts, in order:

1. Buy credits at `claude.ai/admin-settings/usage`.
2. Set a spend limit, the cap on how much of the balance Claude Tag can use each month.

The spend limit is entered at `claude.ai/admin-settings/usage/claude-tag`, in the organization's billing currency.